When input text lacks a value that your schema requires, Claude Sonnet 5.6 can invent one or return output that doesn't match the schema. The risk applies to both structured outputs and strict tool use in the Claude API. Telling the model in the prompt to return `null` isn't sufficient. Change the schema so that `null` is permitted for that value, for example by using `anyOf` and adding the branch `{"type": "null"}`.